Reading a decoded agent token, a developer at an elevator-servicing dispatch company spots a field that seems to repeat the end of the issuer URL and wonders whether to bother validating it.

The token is a workload authorization grant from Claude Managed Agents (beta, by request), a short-lived JWT identifying an agent and its organization. The field is `tenant`:

```json
{
  "iss": "https://identity.anthropic.com/issuers/iss_abcdefghijklmnopqrstuv",
  "tenant": "iss_abcdefghijklmnopqrstuv"
}
```

The mandatory check is that `iss` exactly matches a customer issuer the company stored. Requiring `tenant` to match the same customer is an additional check to consider. Claude Managed Agents gives each customer a unique issuer URL, so `iss` already separates them. Some other issuers serve many customers and distinguish them by `tenant`, which is why the extra comparison is worth weighing.